For grades 6–8 and 9–12, the English language arts reference of Anthropic's `k12-lesson-differentiation` skill sets one default below-level profile, used when no formative data is available: vocabulary and background knowledge gaps. It identifies academic Tier 2 and Tier 3 vocabulary as the most common bottleneck; these are vocabulary categories, separate from the skill's below / at / above student tiers. Claude is told to scaffold semantics and syntax first, since decoding is likely sufficient for word recognition.